An engineering director has two camps on her team: one wants AI agents to do everything, the other trusts only traditional code. Rocket Money's philosophy, which it calls "third way engineering," sides with neither. Aaron Dignan, VP of Product & AI, told Anthropic that most people are either "agent-pilled" or programmatically stuck in the past, and that neither is right. He offered a thought experiment: picture ASI (artificial superintelligence) showing up tomorrow. It would not cancel a streaming subscription by hand in the browser again and again. It would notice the pattern and write code to automate it. Dignan's conclusion is to behave as if that intelligence is already here and let the agent do only the job it needs to do, which is fixing the programmatic part when it breaks. Rocket Money is the company behind Rowan, a financial assistant built on Claude.